**Is `input_tokens` alone a good trigger for background compaction?**

*Python SDK. I compare `usage.input_tokens` to a limit after each Claude reply.*

It undercounts. The reply you just received is sent again on the next request, so add the output tokens. Background compaction (Claude API beta, `compact-2026-09-04`) summarizes while the chat continues, so the trigger also has to confirm that no compaction request is already pending:

```python
conversation_tokens = response.usage.input_tokens + response.usage.output_tokens
should_compact = conversation_tokens > COMPACT_AT_TOKENS and pending is None
```

`pending` holds the future of an in-flight compaction request, or `None`. Set `COMPACT_AT_TOKENS` near your real input budget, with room left in the context window for turns that arrive before the swap. A low value such as 2000 just makes a short test conversation compact.